**Q: I keep mixing up Claude Platform on AWS and Amazon Bedrock. For Claude Managed Agents, is the operator the same on both? And what about Google?**

The operator differs even though both names point to AWS. For Claude Managed Agents, which is in beta on all three platforms:

- **Claude Platform on AWS:** Anthropic operates the service.
- **Claude Models on Google Cloud (Anthropic managed):** Anthropic operates the service.
- **Amazon Bedrock:** AWS operates the service, and the agent's built-in tools run in your AWS account or on your machine.

The two Anthropic-operated platforms each have their own guide describing what differs there. Those differences include how a self-hosted worker authenticates, which sessions can use memory stores, and the absence of MCP tunnels.